**Q: So I got fresh OAuth tokens for an MCP server and want to push them into my Claude Managed Agents vault. I wrote `AccessToken: "xoxp-new-..."` just like at creation, and Go isn't having it. What's different?**

On update the tokens are wrapped in `anthropic.String`, whereas on create they are plain strings. Rotation goes through `client.Beta.Vaults.Credentials.Update` in the Go SDK's beta namespace, and its `OfMCPOAuth` auth variant uses separate update types:

```go
update := &anthropic.BetaManagedAgentsMCPOAuthUpdateParams{
    AccessToken: anthropic.String("xoxp-new-..."),
    ExpiresAt:   anthropic.Time(time.Date(2026, time.May, 15, 0, 0, 0, 0, time.UTC)),
    Refresh: anthropic.BetaManagedAgentsMCPOAuthRefreshUpdateParams{
        RefreshToken: anthropic.String("xoxe-1-new-..."),
    },
}
```

Both `AccessToken` and `RefreshToken` need the wrapper. `ExpiresAt` uses `anthropic.Time(...)` just as it does at creation. The `Refresh` field changes type too, from `BetaManagedAgentsMCPOAuthRefreshParams` on create to `BetaManagedAgentsMCPOAuthRefreshUpdateParams` on update.